**Wanting one fetch path instead of two**

The review tool at a tabletop-game storytelling app has two code paths: an HTTP call for most messages that Anthropic flags, and a file reader for those sent with a user profile. The maintainer asks whether a different credential could remove the file reader.

It might, depending on the organization. With the Safety Cases API on Claude Platform (beta, part of the Compliance API), the credential decides whether a flagged message sent with a user profile is readable. Access tokens never can read one and get a 404 error. Some Enterprise Admin API keys can, but only in some organizations, so not every such key works.

The maintainer first confirms that the organization has a key of this kind. Without one, the file reader stays, using the Transcript file that Anthropic writes to the workspace's Case bucket, if the workspace has a bucket.